`find_resource` is the schema composition example in SEP-2106, a Model Context Protocol (MCP) proposal created 2026-01-06 with Final status. Its `inputSchema`, which describes the tool's arguments, uses `oneOf` so that a caller supplies either an `id` or a `name`. The top level keeps `"type": "object"`.

```json
{
  "name": "find_resource",
  "description": "Find a resource by ID or name",
  "inputSchema": {
    "type": "object",
    "oneOf": [
      {
        "properties": { "id": { "type": "string", "format": "uuid" } },
        "required": ["id"]
      },
      {
        "properties": { "name": { "type": "string", "minLength": 1 } },
        "required": ["name"]
      }
    ]
  }
}
```

Pre-SEP clients may fail to validate an `inputSchema` with keywords beyond `type`, `properties` and `required`.